A patent-search firm with a zero data retention (ZDR) agreement is sketching an agent that works through prior-art filings over many steps. The architect wants a ready-made agent system rather than a custom loop, and asks which way of deploying it stays within the agreement.

Claude Managed Agents (`/v1/agents`, `/v1/sessions`, `/v1/environments`) provides the system, but only one setup qualifies: self-hosted Managed Agents under Legacy ZDR. Every other use is not ZDR eligible, including use under Enterprise Frontier Safeguards (EFS) ZDR, which is in beta. Sessions are stateful resources, and their transcripts persist until deleted.

The architect therefore has two things to settle. First, confirm through the contract terms or the Anthropic account representative that the organization has Legacy ZDR. Second, choose the self-hosted form. HIPAA readiness has no such exception: no Managed Agents sub-feature is HIPAA eligible.